**Q: Checking my understanding of `clear-addin-cache.sh` in the claude-for-msft-365-install plugin: passing only an ID is a preview, and I need another flag for it to act?**

That is right. The script has three modes. With no arguments it lists. With `--id <GUID>` it does a dry run. Adding `--apply` after the ID performs the destructive operation. The plugin's `verify` skill shows all three running against a sandbox directory `$S` that stands in for the real home folder:

```bash
HOME=$S ./scripts/clear-addin-cache.sh                      # list
HOME=$S ./scripts/clear-addin-cache.sh --id <GUID>          # dry-run
HOME=$S ./scripts/clear-addin-cache.sh --id <GUID> --apply  # destructive
```

Here `<GUID>` is the add-in ID to target.